Two experimental drugs and a placebo are going into one trial, and the regulatory affairs associate assembling the protocol needs to keep their instructions from blurring together. The NIH/FDA protocol template in Anthropic's Clinical Trial Protocol skill says that when multiple study interventions are evaluated, Section 6.1 (Study Intervention(s) Administration) and Section 6.2 (Preparation/Handling/Storage/Accountability), with their subsections, should clearly differentiate between each product. The placebo or control product is addressed within each part of Sections 6.1 and 6.2. If the control is handled differently from the study intervention, the protocol states separately how each is handled; if it is handled the same way, the protocol says so. Not every part will be relevant to a given trial, and those that aren't are noted as not applicable. He goes through each subsection product by product, placebo included.